**Forwarding a message to Claude Tag**

Forwarding converts an existing Slack message, for example a bug report or a request that someone posted, into a task for Claude Tag. The message must be forwarded to a channel that Claude is in. The note attached to the forward should do two things: name the deliverable, and say what Claude should do if that deliverable isn't possible. Claude reads the forwarded message itself, so there is no need to retype what it says.